# Porting a Claude API script from the TypeScript SDK to raw HTTP

Replacing the SDK with hand-written HTTP calls moves responsibility for authentication into the script. These steps cover what changes.

**Step 1: Note how the SDK version got its credential.** The two recommended setups are exporting `ANTHROPIC_API_KEY`, or running `ant auth login` with the `ant` CLI and leaving the client constructor empty. Either one is also the standard fix when SDK code meets a 401 `authentication_error`.

**Step 2: Handle the missing-credential case yourself.** With no credential configured, the TypeScript SDK, like the Python SDK, fails before it sends anything, so no 401 is ever caught. A raw request has no such guard. If it lacks an `x-api-key` or `Authorization` header, the Claude API answers 401. The same status comes back for a key in an invalid format and for a key that was revoked or deleted.

**Step 3: Put an OAuth token in the right header.**

```
Authorization: Bearer <token>
```

The following form is a mistake and ends in a 401:

```
x-api-key: <token>
```

**Step 4: Check anything that sits between the script and the API.** A proxy or gateway may read only `X-Api-Key`. That limitation already affects official clients: SDK and `ant` releases whose default API version is `2026-10-21` send even an API key as `Authorization: Bearer`, with Microsoft Foundry clients as the exception. Behind such a gateway those releases receive a 401, and the remedy is to make the gateway read `Authorization`.